**Q: My controller script writes config lines to srt. Am I right that a malformed line, or my script closing the pipe, won't kill the sandboxed job?**

You're right on both counts. On the Anthropic Sandbox Runtime's `--control-fd` channel, which carries config updates one JSON object per line, a line that is not a valid config is reported on stderr and dropped, and the previous config stays in force. The line's content goes to the debug log rather than the terminal. Blank lines are ignored silently.

End of input is not an error either: the command continues under the config last applied. In the other direction, srt exits with the wrapped command and does not wait for your writer to close the descriptor.